Given a choice between "안녕하세요" and its Latin-letter spelling "annyeonghaseyo", a Claude API request should carry the first. Optimal multilingual results from Claude come when text is written the way the language itself is written, so a romanizing step ahead of the request is better left out. Anthropic lists this advice among its multilingual best practices under the name "use native scripts."